**Confirming that SCIM and SSO send Claude different emails**

Proving an email mismatch on a Claude Enterprise plan or SCIM-provisioned Console organization takes two lookups in the Entra Admin Center. The login side is the email claim: Enterprise applications → [Claude app] → Single sign-on → Attributes & Claims, or App registrations → [Claude app] → Token configuration for an OIDC app. The provisioning side is in the Claude SCIM app under Enterprise applications, at Provisioning → Provisioning logs, where a recent person's Modified attributes show the value mapped to `emails[type eq "work"].value`. If each side draws on a different field, the mismatch is real.